The Zoom plugin's scopes reference, part of a partner-built Claude plugin in anthropics/knowledge-work-plugins, matches use cases to Zoom OAuth types and example scopes, the permissions an app requests at authorization. It pairs User OAuth and a scope such as `meeting:write` with an app in which a user manages their own meetings. It pairs Admin OAuth and a scope such as `meeting:read:admin` with an admin dashboard that covers all users.